**`/deadlines` does not calculate due dates**

The `/deadlines` skill in the legal-clinic plugin (anthropics/claude-for-legal) does not compute a deadline from its triggering event, the event that starts the clock. Its own example is a complaint served today with an answer due in 21 days per local rules: the student does that math using the rule and logs the resulting date. The skill gives its reason in these words: "Doing the math autonomously creates a liability the skill shouldn't own; rules vary by jurisdiction and court."